To find out when a User joined an Anthropic organization, a Terraform configuration reads a datetime string in RFC 3339 format. That value is held in `added_at`, which the Anthropic Terraform provider's `anthropic_organization_user` data source lists among its read-only attributes. Its Terraform type is String. In the example below, the User is selected by ID and the join time is output.

```hcl
data "anthropic_organization_user" "member" {
  user_id = "<ID of the User>"
}

output "member_added_at" {
  value = data.anthropic_organization_user.member.added_at
}
```